**toolDetails in otlpContentCapture**

Adding `toolDetails` to `otlpContentCapture` makes the OpenTelemetry export from Claude Desktop on 3P (a third-party provider deployment) include the shell commands Claude runs. Long commands are shortened in the export. Admins should decide what to capture before rollout, keeping in mind the limits of an LLM gateway: it sees model requests and responses, but it doesn't see session events recorded on the device, such as permission decisions.